# Troubleshooting: an `anthropic.environment.work` span carries `error.type`

**Symptom.** A trace from a self-hosted sandbox has an `anthropic.environment.work` span with `error.type` set. The environment worker and the work poller, the Anthropic SDK helpers that claim work items, emit one such OpenTelemetry span per work item. It lasts from the poll that returns the item to the end of its handling, so the failure concerns a single item.

**Identify the item.** Three string attributes name it: `anthropic.environment.work.id` (the work item), `anthropic.environment.id` (the environment), and `anthropic.session.id` (the session that the item belongs to).

**Find where the value came from.** If a request ended the handling, the work span repeats the `error.type` of the failed request's span. Any other failure gives `client_error`.

**Open the children.** They are the spans for requests that the environment worker sent while handling the item, plus a tool span for each tool that it ran. On an SDK request span, read `error.type` as follows:

| Value | Meaning |
| --- | --- |
| An error type such as `rate_limit_error` | The failed call's error type |
| An HTTP status code such as `502` | The error response had no error type |
| `connection_error`, `client_timeout_error`, `client_error` | The call failed in the SDK |
| `api_error` | Set when the server ended a Messages API stream early |

**One ambiguous value.** `client_error` on the work span has two possible origins: a request that failed in the SDK with that same value, or a failure that didn't come from a request. Check whether a child request span shows `client_error` to tell them apart.